**Did `claude config add` only ever take one value per run? I remember having to repeat the command.**

No, that changed in Claude Code 0.2.37, released April 2, 2025. In that version, both `claude config add` and `claude config remove` began accepting multiple values in a single command. These are the command-line commands for adding values to Claude Code's configuration and removing them from it.

Two separators were accepted: commas or spaces. You could therefore pass several values as a comma-separated list or as a space-separated list, and the rule applied to removal as well as addition. Version 0.2.37 was also the release that introduced the `/release-notes` command for viewing release notes at any time.